A rare word, or one never seen before, can be handled by Claude or another language model through smaller units of text, called tokens. Bigger tokens are used where possible because they make pretraining and inference more data efficient. How text gets divided into these units is the tokenization method, and that choice can influence vocabulary size, model performance, and the handling of out-of-vocabulary words.